Even at a 3σ breach, three standard deviations from the baseline, Claude has just two ways to act: open a PR that enters the review gate, or trigger a runbook approved in advance. A 2σ breach gets a read-only diagnosis from Claude, and a 1σ breach produces a log entry and nothing more. These response tiers live in version-controlled config, shown in the "closing the loop" play of Anthropic's AI-native SDLC playbook as a bands.yaml file:

```yaml
metric: ci_test_failure_rate
baseline: rolling_30d
rules: western_electric
tiers:
  1sigma: { action: log }
  2sigma: { action: diagnose,
            tools: "Read,Grep,Bash(gh run view *)" }
  3sigma: { action: propose,
            routes: [pull_request, runbook:rollback-deploy] }
```